**Signs of a declined compaction summary**

Compaction on the Claude API uses a call that writes a summary of the conversation, and safeguards apply to that call. When they decline it, `stop_reason` is `refusal` and no summary exists. With threshold compaction, the response also has a `compaction` block whose `content` is `null`. No fallback runs for a declined summary, so another model won't be tried for it. Keep the original messages in this case.